Rosa runs accounts for a small agency. Her developer's email assistant tells her that an invoice is late, then leaves her to write the reminder herself. She asks whether the reply could include something to click.

The Actions Specification (v2) of the Claude Agent SDK email-agent demo describes that behavior. During conversation the agent creates action instances, which are templates filled in with precise parameters, by including `actions` metadata alongside the `content` of its response. The backend `Session` class handles this, and the system automatically renders the instances as clickable buttons. Shortened, the TypeScript shape looks like this:

```typescript
{
  content: "I found that ACME Corp's invoice is 15 days overdue. Here's what you can do:",
  actions: [
    {
      templateId: "send_payment_reminder_acme",
      label: "Send payment reminder to ACME Corp for Invoice #2024-001"
      // other fields omitted
    }
  ]
}
```

Rosa would see the sentence with the button under it.